**Earlier data stays outside a late-arriving EFS key**

Anything written before an encryption key takes effect goes unprotected by it, and only later writes are covered. That limit applies to the optional customer-held key in Enterprise Frontier Safeguards (EFS), used on Claude Platform when a platform's customer owns the storage bucket. A customer-owned bucket can be set up with no such key at all. Those who do add one are dealing with a second key, because the bucket's own key is separate from the customer's key.